**Does anyone actually own the examples, docs and accessibility for MCP Apps, or is that left to the community?**

It has a named owner. The MCP Apps Working Group charter (initial version 2026-05-21) includes a workstream called developer experience and ecosystem adoption, championed by @idosal (Ido Salomon). It covers the reference host, authoring tools, examples, documentation, accessibility, and discovery coordination.

The status of this workstream is Maintained. That sets it apart from the other headline items in the charter, which are marked either In Progress or Draft. MCP Apps, the subject of all this work, is the official Model Context Protocol extension for interactive user interfaces.